Inside a language-school course builder, the helper that gathers news articles for reading exercises comes back empty-handed every time. Its web tools are switched on, yet each call ends in `url_not_allowed`.

One cause in a multiagent Claude Managed Agents session is allow-lists with no overlap. The `allowed_domains` lists of a roster agent (a helper), its callers and the coordinator (the lead agent) intersect. If the coordinator allows only `grammar.example.com` and the helper only `news.example.org`, the intersection is empty. The tool stays available, its description tells the model about the situation, and every call fails.

Keeping each roster agent's allow-list inside the coordinator's avoids this. Here the coordinator's `web_fetch` entry, and likewise its `web_search` entry, gains the helper's host:

```json
{ "type": "web_fetch", "name": "web_fetch", "enabled": true,
  "allowed_domains": ["grammar.example.com", "news.example.org"] }
```